**Rewriting a shorthand message so Claude can cache it**

A Claude API message written in shorthand holds its content as a bare string, which leaves nowhere to attach a prompt caching setting:

```json
{"role": "user", "content": "Hi there!"}
```

To mark the message as the point up to which Claude should cache its work, a developer expands the string into the longhand format with an explicit text block:

```json
{"role": "user", "content": [
  {"type": "text", "text": "Hi there!", "cache_control": {"type": "ephemeral"}}
]}
```

The added field, `cache_control` with the value `{"type": "ephemeral"}`, is what creates the cache breakpoint.